**We lost the auth token we configured on our Claude API telemetry destination. I assumed I could read it back from the destination object. Which field is it in?**

No field holds it. On a Claude API telemetry destination (the organization's registered OpenTelemetry endpoint), header values are write-only and the API never returns them. The `TelemetryDestination` object has a `header_names` array that lists only the names of the registered request headers.

Suppose you set an `authorization` header in `headers` when calling `POST /v1/organizations/telemetry_destinations`. The returned object shows the name and nothing more:

```json
{
  "header_names": ["authorization"]
}
```

You can use this list to confirm which headers are registered, but the token itself has to come from somewhere other than the Claude API.